A developer who needs to know which events Zoom WebSockets can deliver, and what their JSON looks like, can check an event reference shipped with the partner-built Zoom plugin for Claude. It includes sample payloads for the meeting events as well as for `recording.started` and `recording.stopped`. The reference lives in Anthropic's knowledge-work-plugins repository on GitHub, at the path `partner-built/zoom-plugin/skills/websockets/references/events.md`.